"It feels faster" is all the evidence a farm-management startup has that its crop advisor now checks soil, rainfall and seed prices together. The lead engineer wants a number from the app's Claude Messages API responses.

Parallel tool use puts several `tool_use` blocks, each one a tool request, into a single response, so it can be verified by counting. Take only the responses that contain at least one `tool_use` block, total their `tool_use` blocks, and divide by the number of those responses. An average greater than 1.0 indicates that parallel calls are happening.

Suppose a run has 10 responses: 4 are plain text, and the other 6 hold 15 `tool_use` blocks. The average is 15 / 6 = 2.5. The text-only responses stay out of the denominator. A result of exactly 1.0 would mean every tool-calling response requested a single tool.